When a page that CAISey cited cannot be displayed, the advisor still receives the citation exactly as the document has it, plus the session link at which CAIS shows the thread and its citations. Claude first names the cause in a single sentence: a `render_citation_page` result that was cut short, an error from CAIS, or no means of showing the page or saving it from the result itself. Any file that Claude could not open as the page must not remain beside the document. This fallback is the last step of `providers/cais/cited-pages.md` in Anthropic's Claude for Financial Advisors plugin.